**The claude-tag-oncall plugin: an overview**

Anthropic's claude-tag-plugins GitHub repository contains a plugin named claude-tag-oncall, which gives @Claude in Slack a set of oncall skills. There are six of them: `oncall-init`, `incident-init`, `incident-investigate`, `incident-sitrep`, `incident-postmortem` and `oncall-handoff`. Two of these prepare the ground for the others, and each belongs to a different kind of channel.

An oncall / monitoring channel is a team's standing channel, where its alerts land and the rotation talks day to day. `oncall-init` runs there. It is a one-time setup, and anyone can run it in the team's public oncall / monitoring channel. The skill verifies which tools Claude can reach, learns how the team runs oncall, and shows what it found so that a person can confirm it. The findings are saved as the team's section of the oncall memory, the shared notes that every channel reuses, along with a short note for that channel. A team updates its setup by re-running the skill.

An incident channel is short-lived and opened per incident, and nothing is set up there by hand. `incident-init` runs automatically, once per channel, on Claude's first turn in a new incident or alerts channel. A channel already set up as a team's monitoring channel is excluded. The skill loads the oncall memory, picks the owning team, and posts one short "what's broken / what I can reach" message.

What follows that message depends on the situation. If something was asked, `incident-init` hands off to `incident-investigate`. If the channel was plainly opened for a live outage, the handoff is immediate and needs no ask. In every other case Claude waits to be asked.